**Different reviewers, different permissions**

An architect has made a client deck with Claude. Her partner should be able to change it, a junior colleague should only leave notes, and the office manager just needs to look.

The deck is an artifact, an output created with Claude, and artifacts are private until shared. For designs, decks and docs, she adds people by name or email and chooses what each person can do: view, comment or edit. Her partner gets edit, the junior colleague gets comment and the office manager gets view. A doc offers only view and edit. She could also share a link with everyone in her organization.

Sharing is changed on desktop or web, and anyone she shares with needs a Claude account to open the artifact.